**Free information in transcripts already on hand**

By the time a Claude cost search has measured its noise bar, it holds transcripts from several repeats of the baseline configuration. Those transcripts answer two questions at no added cost: what fraction of tokens is output, and how many turns a task takes. The answers help predict which part of the model × effort grid holds the cheapest passing configuration. Together they make up two thirds of the signals in the round-0 diagnostic.